Rules about when to fan out, how to check results and how finely to split work are written as prose, not as parameters, in Anthropic's Python orchestration mode example on the Claude API with `claude-opus-5-6`. A developer looking for them finds a statement of purpose and then sections labeled Opt-in, Quality patterns, Granularity and Standing consent, in that order. The only structured input is a required list of strings, described as "Independent subtask prompts to run as parallel agents". The prose is the `description` of the custom `Workflow` tool, and the list is `subtasks` in its `input_schema`:

```python
"required": ["subtasks"],
```